Solo lawyers draft briefs, assemble chronologies and prepare depositions just as associates at a firm do, so Claude needs their case theory and a sample brief too. For that reason a user with the `solo` role does not finish setup at Section S3 (Office management and landscape) and goes on through the same questions that a `firm-associate` user answers. Those shared questions are the firm-associate path of the `/cold-start-interview` skill in Anthropic's claude-for-legal litigation-legal plugin.